A `thinking` block can be the first content block in a Claude Sonnet 5.5 response on the Claude API. Under adaptive thinking, this opening block has an empty `thinking` field when the default `display: "omitted"` applies. Under `between_tools`, the setting without up-front thinking, the opener can be a progress-update `thinking` block, which summarizes a user-facing note from the model. Client code should therefore check each block's type and never presume that text comes first.